**Q: I assumed Claude could skim just the relevant part of the helper docs in the claude-agent-sdk-demos docx skill to save time. Is partial reading allowed?**

It isn't. The docx skill labels this step "MANDATORY - READ ENTIRE FILE" and tells Claude never to set any range limits when reading the reference file. Which file applies depends on the task. Before creating a new Word document, Claude must read `docx-js.md`, about 500 lines covering detailed syntax, critical formatting rules and best practices. Before editing an existing document, it must read `ooxml.md`, about 600 lines covering the API of the Document library (the skill's Python tool for editing) and the XML patterns for directly editing document files. In both workflows the complete read, from start to finish, is the first step.